Dropped thinking blocks carry a cost in output tokens on Claude Fable 5.2, and the size of that cost is not fixed. It depends on how frequently the harness, meaning the code that builds requests, edits earlier turns. Anthropic tested the worst case, in which earlier thinking was dropped on every single turn. Claude Fable 5.2 redid its thinking and consumed more output tokens. On the Messages API, dropping happens with the beta value `"drop_block"` for `thinking.block_binding.prefix_mismatch_behavior` (header `thinking-binding-controls-2026-08-01`).